*"Picking up EH-RFQ-0912 from your Open work page, paused at step 5."* A first line like this opens the reply when a customer's answers arrive for an inquiry that came from that page. Each answer is paired with its question using the numbering stored in `open_questions`, extracted at step 2 with its own source reference, and used to shrink the gaps register before step 5 scores bid/no-bid again. The same inquiry is revised rather than a new one started. This is how the `rfq-to-quote` skill of Anthropic's Claude for Manufacturing plugin resumes.